**Q: I assumed the escalation-flagger draft gives the approver a simple yes or no on the clause. Does it?**

It offers three paths rather than two. The template in the escalation-flagger skill, from the commercial-legal plugin in Anthropic's claude-for-legal repository, lays them out like this:

```markdown
**Options:**
1. **Accept** — [one line on why this might be okay]
2. **Push back with:** "[proposed counter-language]" — [one line on likely counterparty reaction]
3. **Walk** — [one line on whether that's realistic given the business context]
```

The middle option includes actual counter-language the team could send back, together with a note on how the other side will probably react. The Walk option comes with a line on whether leaving the deal is realistic for the business.